"When does the meteor shower peak?" has a different clock time for every stargazer. An astronomy app built on Claude Managed Agents finds out where the user's clock is set only after the phone reports in, by which point the session already exists.

Runtime-fetched details like this belong in a `system.message` event, which appends to the session's system context and applies from that turn onward. In the Python SDK, the call takes the session ID and an `events` list:

```python
client.beta.sessions.events.send(
    session.id,
    events=[
        {
            "type": "system.message",
            "content": [
                {"type": "text", "text": "The user's current timezone is America/New_York."},
            ],
        },
    ],
)
```

Two conditions apply. The agent's primary model must support the event (Claude Opus 4.8 and later do, Claude Sonnet 5 does not). A standalone send like this one is also rejected while the session is idle with `stop_reason: requires_action`, waiting on pending tool events.